**Bad value or archived key: two project tags rejections**

A project tag pairs a tag key with a value, and the Claude Admin API (project tags beta) can reject either half with status `400`. If the tag key itself has been archived, the error code is `tag_key_archived`. If the value violates the rules that tag values must follow, replace it with a conforming one; that failure is reported as `invalid_tag_value`.